To question one part of a Claude Science result or have Claude refine it, open the figure, table or notebook file, click that part, and write a comment. In a figure you can also drag across an area to mark it. For a single point that you want handled now, choose **Send**. With several points to raise at once, choose **Queue** so the comments are gathered and sent together. Team and Enterprise organizations must have **Artifacts** on for commenting.